**Where `/ship` and `/steward` send your sign-in**

`/ship` and `/steward` are Claude Code commands that work on a pull request from your session. On GitLab, Bitbucket, or Azure DevOps, they use the host's web API, and Claude Code sends your sign-in (a token or password) to gitlab.com, api.bitbucket.org, dev.azure.com, or your self-hosted server. You're asked first only when the destination is a self-hosted server. For the three public addresses, Claude Code doesn't ask beforehand.